**Links on commitments logged for Claude Tag**

A link attached to a commitment in your own Claude Tag channel (a Slack channel shared only by you and Claude) gives Claude something to check before calling the item done. Add one when the work lives somewhere Claude can reach through the channel's connections, which an admin sets for that channel. A pull request review you owe is a typical case: paste its link along with the forwarded message or note that records the commitment.